When budgeting, look at your cloud provider's bill. It covers key operations, storage, reads, writes and any applicable network transfer, and the transfer portion can be affected because Anthropic reaches your bucket from Anthropic's own regions. Pick the bucket's region and cloud account ahead of setup. Anthropic adds no fee for the feature involved, Enterprise Frontier Safeguards, which is in beta on Claude Models on Google Cloud (Anthropic managed).